Reviewers of a grant proposal drafting tool built on Claude keep asking two things about its eval report: what a score of 7 means, and why a web search column appears when the tool never searches.

Two optional top-level fields in the hillclimb report's `state.json` (schema v2) address these questions. `metrics_md` is a string holding a free-text rubric in markdown, which suits an explanation of the scoring. `perf_fields` is a `PerfField[]` listing the runtime fields to surface. When it is absent, the renderer uses the default set: `cost_usd`, `in_tokens`, `out_tokens`, `web_searches`, `tool_calls` and `latency_s`.

```json
"perf_fields": [
  { "id": "cost_usd" },
  { "id": "out_tokens", "label": "Output" }
],
"metrics_md": "**clarity**: 7 means a reviewer needs no follow-up questions."
```

The built-in adapter passes `perf_fields` through from `.claude/hillclimb/<flow>/_state.json` when present, so changing columns needs no custom adapter.